**The self-hosted resource rule and its error text**

The resource rule for self-hosted environments in Claude Managed Agents (beta) admits one type, `memory_store`. It binds sessions and deployments alike. A `file` or `github_repository` resource is rejected with status 400 and this message:

```
Environment env_... is a self-hosted environment. `resources` are not supported with self-hosted environments.
```

Although the wording mentions `resources` in general, memory stores are the accepted exception. Claude Platform on AWS and Claude Models on Google Cloud (Anthropic managed) don't allow memory stores on self-hosted sessions either.